A chief information security officer at an insurer is drawing up a shortlist of vendors. She wants to know which partner tools built on Claude she might be able to fund from her company's commitment with Anthropic.

The "Agents and products" page on Claude Marketplace lists Claude-powered software products from Anthropic's partners. The products listed include:

- Chainguard
- Checkmarx
- CrowdStrike Charlotte AI
- Cyera
- Doppel
- Rubrik Code Guardian
- Runlayer
- Tanium Cloud
- Tenable Hexa AI
- Tines 3B

An eligible organization can put a portion of its Anthropic commitment toward eligible products from participating partners. Since buying through Claude Marketplace is in limited preview, she selects "Request to buy" or talks to her Anthropic account team to learn whether the insurer is eligible.